Before each refactor of his payments service, Marcus switches Claude Code to one model to think through the design. He then switches by hand to another model to write the code, and he often forgets the second switch.

`opusplan` in Claude Code picks its model according to whether Plan Mode is on. While Plan Mode is active, it uses the model ID in `ANTHROPIC_DEFAULT_OPUS_MODEL`. When Plan Mode is not active, it uses the model ID in `ANTHROPIC_DEFAULT_SONNET_MODEL`. To choose the exact model for each phase, Marcus sets both variables before launching:

```bash
export ANTHROPIC_DEFAULT_OPUS_MODEL="<model-id-for-planning>"
export ANTHROPIC_DEFAULT_SONNET_MODEL="<model-id-outside-planning>"
claude
```

These two variables also decide what the `opus` and `sonnet` aliases resolve to, so changing them affects those aliases as well. Exported this way, they last for that terminal session only.